**"The version you want served" changes when you move**

In the setup of a Plugins API release pipeline, the version you want served is the one whose content scan you check. Moving to another version gives it that role, so its scan has to be checked too. You may move while the first scan is still `processing`, but not by uploading the same files. If you upload a new version, it gets the same result, and the files leave nothing more to change, do not upload again. Contact support.